**A shared helper that serves several models**

Many codebases build every Claude API request through one helper function and pass the model in as an argument. If that helper hard-codes a single thinking setting, its author cannot assume uniform behavior across callers, since Claude Platform defines the handling of each value model by model. Every model routed through the helper therefore needs its own check against the chosen value. The setting in question is the `thinking` field, which is where a request configures thinking.